Every night, Sofia's scheduled job runs Claude Code unattended to summarize alerts from a hosted monitoring service. Last night the service went away partway through, and the job carried on with a summary that lacked monitoring data.

That is the expected behavior for a remote Model Context Protocol (MCP) server that drops mid-session. Claude Code first tries to reconnect up to five times. In `claude -p` runs (non-interactive mode) and in Agent SDK sessions, if all five attempts fail, Claude continues without that server's tools until the server reconnects.

Recovery can still happen later. If the last attempt fails with a transient error, such as a timeout, Claude Code can keep retrying an HTTP or SSE server for up to about a day. A long-running job like Sofia's can therefore regain the monitoring tools once the server reconnects.